A prompt asking the user to copy a URL or code from the browser into your terminal tool is off limits, even when the tool runs on a remote machine. The callback has to arrive at the app by redirect. For a session over SSH, tell the user to forward the port that the redirect uses. Desktop and command-line apps built on Sign in with Claude, a beta service, can get the callback this way through a local redirect URI.